Sending `null` is how a Slack setting for Claude returns to inheritance, but two stored values refuse it. How Claude participates in a channel, called the reply mode, can't be cleared once stored. Neither can an environment that is a restricted runner pool, a pool picked by an organization owner in claude.ai and usable by only some members. Either attempt gets `400` from the Claude Tag API, a Claude Enterprise-only beta.